**Lost CA or unexplained CA?**

One leftover entry under **Certificates** that matches a certificate authority (CA) an install lost is accounted for on a Claude Enterprise MCP tunnel, provided its key couldn't be exposed. Possible key exposure removes that status. Revocation alone isn't sufficient for an entry that nobody can account for, even once the Owner has carried it out. On research preview tunnels, release 3.0.0 or newer is assumed. The additional action is the compromised-tunnel response.